**One of our services is written in a language with no Anthropic SDK support. Is Workload Identity Federation for the Claude API off the table for it?**

It is still available. The SDK normally runs the exchange and refresh loop, but underneath is an HTTP request that you can make yourself, either for a language without SDK support or for debugging. Post your identity provider's JWT to `POST /v1/oauth/token` with the RFC 7523 `jwt-bearer` grant. Include the federation rule ID, service account ID and organization ID, plus the workspace ID when the rule covers more than one workspace. The response follows RFC 6749 §5.1. Because the returned access token is short-lived, your code has to repeat the exchange before it expires.